**Q: I launch a container per session from the Managed Agents poller. Should `auto_stop` be on or off?**

Turn it off if the container is what makes the stop call. On the Claude Managed Agents work poller for self-hosted environments, `auto_stop` makes the poller post a stop signal after its iterator exits. In a per-session container design, the orchestrator only hands work off, and the launched container can own stopping. For instance, the SDK worker's `handle_item()`, which services one claimed item, force-stops the item itself.

The spelling varies by SDK: `auto_stop=False` in Python, `autoStop: false` in TypeScript, and `AutoStop: param.NewOpt(false)` in Go.